Keisha is opening a tutoring center in the United States with ten instructors. Cash flow is tight, so she wants to pay for Claude month by month, and she needs a line for it in her budget along with the day the charge lands.

A Claude Team plan with monthly billing suits her. In Anthropic's monthly billing example, a plan has 10 Standard seats on January 1, the first day of its billing cycle. The amount charged is $25 × 10 seats = $250, due on January 1. A monthly Team plan is charged for the number of seats on it at the beginning of each billing cycle, so Keisha's budget line belongs at the start of the cycle. The $250 figure reflects US prices and leaves out taxes. Prices and plans are subject to change at Anthropic's discretion, and claude.ai/upgrade shows current pricing.